Reading team information from Zoom Revenue Accelerator takes a different admin OAuth scope for each kind of data. Unassigned team users are listed with `zra:read:unassigned_team_users:admin`. A team's managers come through `zra:read:team_managers:admin` and its members through `zra:read:team_members:admin`. The account's teams are listed with `zra:read:team_list:admin`, while details of one team use `zra:read:team:admin`. The Zoom plugin in Anthropic's knowledge-work-plugins repository records these five in its granular-scopes reference.